A tool called `legal_research` is what Claude gains from Jus Mundi's arbitration listing in the Claude marketplace. It is the only tool that the listing names. The listing that provides it, which can be added to Claude and uses Jus Mundi's speed-oriented Light AI mode, is Jus AI by Jus Mundi (Light Mode).